Launching a comprehensive AI transformation, with multiple pilots running across functions, is the course recommended for organizations whose readiness self-assessment totals 30-48 points. That total is the sum of scores from 1 to 6 on eight dimensions, including executive commitment and AI/ML maturity. Anthropic's Enterprise AI Transformation Guide gives the 30-48 range the label High Readiness in the scoring guide for its readiness matrix.